**Developers use Claude Desktop and Claude Code. Will the default workspace cap hold them?**

*Our engineers sign in with their Claude Console accounts and land in the default workspace. My plan is a monthly spend limit there to contain costs. Enough?*

Not by itself. A spend limit on the default workspace might fail to count or stop certain usage in that workspace:

- Claude Code or Claude Desktop usage when a member signs in with a Claude Console account and uses the default workspace, which is your exact case
- Usage from the Claude Console, such as playground
- Claude Managed Agents sessions

The limit that does cover all three is your organization's spend limit. Treat that organization-level figure as the cap for this usage, and don't rely on the default workspace's limit to halt it.